A freelance medical writer is preparing an explainer on how Medicare treats cardiac rehabilitation. He works alone with his own Claude account and is tired of copying policy text into the chat one paragraph at a time.

The CMS Coverage connector lets Claude search the CMS Medicare Coverage Database itself, including National Coverage Determinations, Local Coverage Determinations and billing articles for Medicare Part B. An individual Claude user turns it on in three steps:

1. Navigate to Settings > Connectors.
2. Find "CMS Coverage".
3. Click "Connect".

He can then ask, "Show me the documentation requirements for billing cardiac rehabilitation services." By connecting, he agrees to abide by any applicable third-party license agreements on the returned data. Part D drug formularies and Part A inpatient hospital coverage are not included.